A trade journalist covering financial technology wants an example of a software vendor saying that AI features helped it win and keep customers, with a named executive on the record.

Anthropic's case study on BlueFlame AI supplies one. BlueFlame uses Claude to give lean investment teams institutional-scale analysis and to surface insights they might have missed, and the case study says this capability has proven transformative for both clients and BlueFlame's business. Henry Lindemann, COO and co-founder, said, "We're able to do something unique in the market." He went on: "It's driving client acquisition and retention, while proving that generative AI really works for investment firms." The journalist should attribute these statements to Lindemann, and the case study gives no acquisition or retention figures to accompany them.